An iOS team works in Xcode, which can hand Claude Code a tool server of its own. Their company has turned on the `disableSideloadFlags` setting, and the team lead asks IT whether Xcode's server can still be passed in without switching that setting off.

It can, through `allowedMcpConfigFlagServers`. This Claude Code setting lets an app such as Xcode pass an MCP server to Claude Code while `disableSideloadFlags` is on. MCP is the open standard that such servers follow.

The key's scope is `Managed`, which means it belongs only in the settings that the organization deploys. The iOS developers cannot put it in their own `~/.claude/settings.json`, `.claude/settings.json` or `.claude/settings.local.json`, so the change is IT's to make, and `disableSideloadFlags` can stay on.